A research lab's administrator has been asked a simple question by the principal investigator: who currently belongs to the workspace that the lab uses for its experiments? He would rather get the answer from a request than assemble it by hand.

In the Claude API, the operation for this is List Workspace Members, part of the organization Workspace Members resource. It is a GET request to the workspace's members path:

```
GET /v1/organizations/workspaces/{workspace_id}/members
```

He replaces `{workspace_id}` with the ID of the lab's workspace. No user ID appears in the path, since the request concerns the workspace's members as a group. The method matters here: the same path called with POST is Create Workspace Member, so a listing must use GET.